**How artifacts are built when file creation is on**

Claude's computing environment is the private sandbox where Claude writes and runs code, such as Python or JavaScript, for code execution and file creation. With file creation on, Claude also uses this environment to create artifacts, which include HTML or React apps, markdown documents, mermaid diagrams and SVGs. As a result, the artifact experience may look slightly different from the one users are accustomed to.